**Q: Altimate Code is just a wrapper for running dbt commands, right?**

No, the described scope is wider than that. Altimate Code, a plugin in the Claude marketplace, delegates dbt and warehouse work to a specialized command-line (CLI) agent called altimate-code, and the plugin's listing credits that agent with "100+ purpose-built data tools". Building, testing and running dbt ("dbt build/test/run") is one of the areas that the listing names. The others are SQL analysis, column-level lineage, warehouse profiling, FinOps and connectivity to databases and warehouses. The 100+ figure comes from the listing and counts the tools of the altimate-code agent, which is the component that takes on the delegated work.